A sales operations analyst needs a custom dashboard that combines data from several places, and the engineer who usually helps is booked. She assumes that doing it herself with an AI tool would demand technical training.

Jamf's experience with Claude Cowork points the other way, according to Nick Benyo, a software engineer there. He told Anthropic his biggest surprise was that engineers were not driving the broadest adoption. People across Jamf used Cowork for data blending, analysis and dashboard building, and he called bespoke dashboarding "huge." Tasks that previously required a BI tool or an engineer's help were being done by people themselves in minutes. Nobody had to teach them how to write a skill (a reusable Cowork workflow) or explain what an MCP server is. Benyo said the barrier is not technical skill but knowing what you want and making sense of what comes back.